Reading Anthropic's detailed documentation for the Haiku, Sonnet and Opus models at version 5.5 means opening three links, since each model is documented separately. Claude Opus 5.5 is covered at https://www.anthropic.com/claude-opus-5-5-system-card, Claude Sonnet 5.5 at https://www.anthropic.com/document/claude-sonnet-5-5-system-card, and Claude Haiku 5.5 at https://www.anthropic.com/document/claude-haiku-5-5-system-card. Each document is a system card named for its model, for example the Claude Haiku 5.5 System Card.